**Is `flagged_messages:read` limited to a single workspace like the `workspace:` scopes sound, and can anyone on my team set it up?**

This Workload Identity Federation scope reaches further than one workspace. It opens the Safety Cases API endpoint that reads a flagged message from any workspace in the organization.

Setup is restricted, so not just anyone can do it:

- An organization admin must create the federation rule, and must do so in the Claude Console.
- After that, only an organization admin can edit the rule or change its issuer's signing keys.
- The rule's service account needs the `admin` organization role.

An `org:admin` access token is no shortcut, because it can create or modify only `workspace:developer` and `workspace:inference` rules.